**Q: PrivateLink to `aws-external-anthropic.{region}.api.aws`: supported or not? The "external" in the hostname makes me doubt it.**

It is supported. That hostname is the base URL for Claude Platform on AWS, the Anthropic-operated Claude API platform that you access through your AWS account, and AWS PrivateLink can connect your VPC (virtual private cloud) to that endpoint.

The rest of the arrangement is the platform's standard one. Requests use Claude API paths in the form `/v1/{endpoint}` and authenticate with AWS IAM (SigV4) or a Claude Platform on AWS API key. Anthropic operates the stack and is the data processor for inference inputs and outputs.